# Pre-launch checklist: an integration with Claude project tags

Before a script that manages project tags through the Claude Admin API goes into production, confirm each item below. A project tag gives a project a value for one of the organization's tag keys.

**1. Requests go to the right paths.** Every project tag path sits under `https://api.anthropic.com/v1/organizations/apps`. One project's tags are read and changed with these two calls:

```
GET  /projects/{claude_project_id}/tags    Get Project Tags
POST /projects/{claude_project_id}/tags    Update Project Tags
```

**2. The beta is accounted for.** The feature has beta status, and its beta header is `ce-project-tags-2026-10-09`.

**3. The first call of every run lists the tag keys.** That call is `GET /project_tag_keys` (List Project Tag Keys). A `404` error from it must end the run.

**4. Project IDs pass through untouched.** The script handles each `claude_project_id` as an opaque string. It doesn't parse the ID, and it sends exactly what it was given.

**5. No saved copy of `allow_any_value` survives a run.** An organization owner can move a tag key between **Predefined values only** and **Any value** in claude.ai whenever they choose, so yesterday's setting may be wrong today.

**6. The script copes with a list that it can't see.** After a switch to any value, the tag key still has its list, but the API stops returning it. Values that are archived on that list continue to be refused.

**7. The request count has been estimated.** A request names a single project or adds a single value, and each one counts toward the organization's Admin API rate limit. Tagging 800 projects therefore takes 800 update requests, and the schedule has to allow for them.